**Q: Can Claude Cowork redo my account health checks every week without me kicking them off?**

Yes, with a scheduled task. Type `/schedule` in the prompt, or open Scheduled in the Cowork sidebar. This example runs `/pipeline-review`, the Sales plugin skill that scores account health, across all your accounts:

```
/schedule Every Monday at 7am, run /pipeline-review for each account in my book and write the summary to the matching health folder under Accounts. Roll up anything red into one digest at the top.
```

Each Monday at 7:00 AM, Claude Cowork writes a fresh summary to every account's health folder and gathers the red accounts into one digest.